Ninety-nine is the default size of the HTTP connection pool behind a Ruby client for the Claude API. A request that arrives while all connections are checked out waits its turn, and the wait uses up part of its request timeout. Pools are not shared between client instances, so building more clients creates more pools. In most settings, an application using the Anthropic Ruby SDK should create one `Anthropic::Client` and reuse it.